# Archive or Delete an Agent Memory Store? A Decision Guide with Compliance API Activity Types

An agent memory store on the Claude API platform can be archived or deleted. The two actions behave differently and leave different entries in the Compliance API activity feed (`GET /v1/compliance/activities`).

**Archive it when the goal is to stop further use.** An archived store rejects new memory writes, and it cannot be attached to new sessions. Deletion and redaction are still permitted on it for privacy scrubbing. The feed records the action as `platform_memory_store_archived`.

**Delete it when the store should be gone.** The entry is `platform_memory_store_deleted`. For very large stores, the memory content may finish being removed asynchronously, so this entry alone does not show that removal is complete.

**Neither is needed for a change of label.** Editing a store's name, description or metadata produces `platform_memory_store_updated`. A new store produces `platform_memory_store_created`.

**Individual memory documents use shorter names.** Look for `platform_memory_created`, `platform_memory_deleted` and `platform_memory_updated`, the last of which covers a change to a document's content or path.

**Dreams have their own types.** A Dream is an asynchronous memory-consolidation job. Its creation is `platform_dream_created`, its archival is `platform_dream_archived`, and a cancellation before completion is `platform_dream_cancelled`.

To review both ways of retiring a store in one query:

```http
GET /v1/compliance/activities?activity_types[]=platform_memory_store_archived&activity_types[]=platform_memory_store_deleted
```